**Four adversaries compared against a Claude Enterprise MCP tunnel**

An MCP tunnel carries Claude's requests from Anthropic to a proxy in your network inside a TLS session. The session's value depends on what the adversary can do.

| Adversary | Can do | Can't do |
| --- | --- | --- |
| Caller on the internet | Nothing through the tunnel | Pass Anthropic's restriction on tunnel access |
| System that only forwards or logs the Anthropic-to-proxy hop | Carry the encrypted traffic | Read the requests or their credentials on that hop |
| Active system between Anthropic and the proxy | Drop traffic, or send its own requests to the proxy | Read or change MCP payloads inside the session |
| Holder of a connect token alone | Divert requests to their own tunnel client, where they can fail | Read the requests |

A connect token authenticates the tunnel client's outbound TLS connection, so a client without a valid one receives none of the tunnel's requests.

The third row explains why every MCP server must authenticate its callers: the TLS session is no evidence that Anthropic sent a request.

Anthropic's content delivery network (CDN) needs separate treatment. While it merely relays the Anthropic-to-proxy hop, it fits the second row. It still sees tool arguments and results on the first hop, between a member's app and Anthropic. A compromised CDN is far stronger. It can capture the connect token and the setup token in transit, or take the claude.ai session of an Owner or Primary Owner, who can create both tokens. The TLS session doesn't stop such a CDN from adding its own certificate authority (CA) and receiving your requests.